**Deleting `thinking` and `redacted_thinking` blocks after removing text**

`thinking` and `redacted_thinking` blocks can repeat text from earlier in a Claude API conversation, and you can't read or edit what is inside them. After removing a secret, personal data, or injected text on a model with preserved thinking, such as Claude Opus 5.5, delete every such block that comes after the text's first appearance. If the text was in `system` or `tools`, delete all of them. Sending `"drop_block"` falls short here because the blocks stay in your stored history. The conversation continues without that reasoning.